Before her team installs a plugin, a developer named Priya reads the shell commands it runs. She wants to know how a wallet address gets into a web request, since building URLs out of shell variables makes her wary.

In the TRES Finance plugin for Claude Code, the tres-asset-balance-validation skill checks TRES wallet balances against DeBank, and its requests take this form:

```bash
curl -s -G \
  -H "AccessKey: ${user_config.DEBANK_API_KEY}" \
  --data-urlencode "id=$WALLET_ADDR" \
  "https://pro-openapi.debank.com/v1/user/all_token_list"
```

The skill uses `--data-urlencode` together with `-G` so that the wallet address is never shell-interpolated into the URL string. The address is passed as the `id` parameter, and the DeBank key from the plugin's user config is sent in the `AccessKey` header. The call for DeFi positions is identical except that its URL ends in `all_complex_protocol_list` instead of `all_token_list`.